Programmatic Tool Calling (PTC) lets Claude call tools from code in the code execution environment, so irrelevant data can be removed before it reaches the model's context window. In the Claude Cookbook's expense example, published November 24, 2025 and run with `claude-sonnet-4-6`, the final Claude API response used 5,611 input tokens and 205 output tokens, 5,816 in total. The mock expense API in that example can return several hundred records per employee, each with extensive metadata such as receipt URLs, approval chains and merchant details.